`AWS credentials expired or invalid` and `AWS authentication failed` are two Claude Code error messages whose trigger changed in v2.1.273. Before that version, each appeared only when `awsAuthRefresh`, the configured AWS credential refresh command, was in place. From v2.1.273 on, they are no longer limited to that configuration. The first message covers a 401 from Claude Platform on AWS or the Mantle endpoint; the second covers a 403 from your AWS provider or a 401 from Amazon Bedrock.